**The exit branch of the basic Claude tool loop**

The `else` branch of the basic manual tool loop on the Claude Messages API returns the first response whose `stop_reason` is anything but `tool_use`, treating it as the final answer. That assumption breaks with async tools, since one of their calls may still be running when such a response arrives. Neither this loop nor the SDK tool runner supports them; a purpose-built async tool loop is required.

```python
if response.stop_reason == "tool_use":
    tool_results = execute_tools(response.content)
    messages.append({"role": "assistant", "content": response.content})
    messages.append({"role": "user", "content": tool_results})
else:
    # Final response
    return response
```